A dashboard that labels the latest version of an organization-owned plugin as "live" can be wrong. As of a gradual rollout announced on December 18, 2026, an update synced from Git may be waiting for its content scan while members continue with the version they already have. Newest and served can therefore be two different versions, and developers need to revise Plugins API code built on the assumption that they match.